**I'm writing a runbook for the preserved-thinking self-test. Is there just one way it can go wrong?**

Give it two failure branches, and end both with "stop measuring". `drop_block_probe.py --self-test` mints a thinking block on a model like Claude Sonnet 5.5, then replays it twice: once honestly and once with the first user message edited.

- **Edited replay, no drop.** The probe prints `NOT WIRED` and exits 1. The check that binds thinking to its conversation isn't running for this request, so any later count would be meaningless.
- **Honest replay, drop reported.** Something in the probe's path, such as a proxy, an SDK middleware or a serializer, is already editing the history.

The two point to opposite problems: a check that is absent, or an edit that nobody intended. Record both responses in your report.